**Finding work that Claude produced on claude.ai after moving to Claude Desktop on 3P**

A conversation brought from claude.ai into Claude Desktop in third-party (3P) mode has output files, and these hold the last version of what Claude built there, with prior revisions dropped. If the conversation reports that some content was left out, a size limit was passed and the remainder didn't come over. This is how the claude.ai import treats artifacts and the files that Claude wrote using its file-creation tool.